Before writing any code, a biology postdoc wants a rough sense of how large a conversation gets when an agent reads eight literature reviews and takes notes along the way.

A close reference point exists in the Claude Cookbook context engineering notebook (March 20, 2026). Its baseline research agent, run through the Claude API in Python with no context management (no compaction, clearing or memory), read reviews of about 40K tokens each, appendix tables included. It finished in 5 turns, made 8 file reads, recorded 2 notes and peaked at 335,279 tokens of context.

For the postdoc, that number points to a model. It sat comfortably inside a 1M-token context window, the size that Claude Sonnet 4.6 and Claude Opus 4.6 provide. It was far beyond 200K, the limit at which earlier models would have hard-stopped the run before the synthesis was written.